**Q: Why bother holding out cases at all? With a small eval for my Claude app, reading every transcript seems like it would give me more to learn from.**

A: It would give you more material and cost you the result. When you hill-climb (change the app, re-run a fixed eval, repeat), the two splits have separate jobs. The train transcripts are what the analysis reads to propose changes, and the held-out test set produces the headline score. That wall is the only thing that distinguishes a real improvement from one overfit to the cases you studied. Keep test transcripts closed, and let no test-case content influence a proposed change. Once either happens, the headline number loses its credibility.